**Sorting exercise: an analytics assistant's tool calls**

An analytics assistant on `claude-sonnet-5-6` uses the Claude Messages API. Its developers want async tools, where the first result of a slow call has `status: "running"` and the final result follows later. They logged one session and sorted each call by one rule: a call can be async only if its tool is a custom tool that the request defines.

| Call in the log | Async? | Reason |
| --- | --- | --- |
| Claude calls the custom tool `export_report` | Yes | It is a custom tool defined in the request |
| Claude's code calls `export_report` through programmatic tool calling | No | Calls made by Claude's code are excluded |
| Claude called `old_export`, since dropped from `tools` | No | The request no longer defines the tool |
| A server tool runs | No | Server tools are excluded |
| A tool of the MCP connector runs | No | MCP connector tools are excluded |
| Claude runs a long script with the bash tool | No | Bash is an Anthropic-schema client tool, like the text editor, memory and computer use tools |
| Claude calls `wait` | No | The wait tool itself can't be async |
| The custom tool search returns `tool_reference` blocks | No | Results with these blocks are excluded |

Two rows need follow-up work. For the long script, the team adds a custom tool, which can be answered with a running result:

```json
{
  "name": "run_script",
  "description": "Run one analysis script. A run takes minutes.",
  "input_schema": { "type": "object", "properties": { "path": { "type": "string" } }, "required": ["path"] }
}
```

For the tool search, the application lets the tool finish and then answers with one final result that has only the `tool_reference` blocks.